The engineering lead of a museum's web team is planning a training afternoon. His colleagues already use Claude Code, and their questions have moved on: how to connect their other tools, how to share what the team knows, and how to use the automatic setting safely. Before he books a room to show a talk, he wants to know whether one covers this ground.

The Code with Claude session "Beyond the basics with Claude Code" names four mechanics. The first is CLAUDE.md done well. The second is wiring tools in with MCP, which matches the question about connecting tools. The third is packaging team knowledge as skills, and the fourth is using auto mode safely. The session presents these four as what separates basic Claude Code use from real leverage, so he can play the recording and list the four topics as his agenda.